**We moved our collector back to the standard traces path. How do I drop the custom traces URL from our Claude API telemetry destination, and will I have to re-enter the auth headers?**

Update the OpenTelemetry destination with `traces.endpoint_url` set to `null`:

```json
{
  "traces": { "endpoint_url": null }
}
```

On update, `null` removes the custom traces URL. The Claude API then posts traces to the destination's top-level `endpoint_url` with `/v1/traces` appended. You don't need to re-enter the headers, because a change of `traces.endpoint_url` alone keeps the registered headers.

On create, with `POST /v1/organizations/telemetry_destinations`, sending `null` for this field is the same as leaving it out.